A precision calculation bug flagged in NVIDIA's open-source PhysicsNeMo repository was at first disputed by the engineer involved. The AI reviewer answered by presenting relevant git history and by comparing the code with similar functions across the codebase, after which the engineer accepted the finding as correct. Anthropic's case study presents the episode as the kind of multi-step, evidence-backed investigation that an agentic architecture enables. The reviewer was Greptile, running on the Claude Agent SDK.